**The per-component table in `claude plugin details`**

The per-component table gives each skill, agent or command of a Claude Code plugin one row with two rounded token estimates. The always-on column holds the component's share of what is added to every session. The on-invoke column holds the cost of its body, which loads only when the component runs and is paid each time a skill or agent fires.

```text
component       always-on  on-invoke
format-code           ~40        ~30
lint-fix              ~50        ~30
style-reviewer        ~40        ~40
format-all           < 20        ~30
```

In this output for the example plugin `formatter`, `lint-fix` is the largest always-on contributor.